**Q: New to dreaming in the Anthropic Ruby SDK. When I create a dream, can I choose whether my existing memory store gets changed or a fresh one gets made?**

Yes, with version 1.62.0 or later. Released on 2026-08-13, that version of the Anthropic Ruby SDK added `output_behavior` to dream creation. It selects between two outcomes: creating a new memory store, or updating the input store in place.

Dreaming itself arrived about a month earlier, in version 1.56.0 (2026-07-16). Versions 1.56.0 through 1.61.0 therefore support dreaming but predate `output_behavior`. If you need to control where a dream's output goes, 1.62.0 is the minimum version, and support for dreaming alone is not enough.